Building on Managed Agents means taking care of a refused turn through separate handling, because the Claude SDK's automatic retry on backup models doesn't reach that product. Only requests to the Messages API get that retry. The feature with this limit is client-side fallback, a beta SDK middleware that handles calls to the beta Messages methods.